**Why do teammates on the same gateway compact at different points?**

*We all use one Claude apps gateway, but my terminal session compacts near 400K tokens, a colleague's runs much longer, and another sees only 200K on Opus. What's going on?*

Compare your Claude Code versions, because older clients handled context differently in terminal sessions signed in through `/login`.

Before v2.1.334, sessions with the 1M window compacted at about 967K tokens. Before v2.1.287, Claude Code treated the Opus and Fable models as having a 200K window unless the model ID ended in `[1m]`.

The current default is the 1M window with compaction near 400K tokens on Opus 4.7 and later, Sonnet 5 and later, Haiku 5.5, and the Fable models. Colleagues on a version before v2.1.334 get that default by updating.